Images already on your Kubernetes nodes can keep self-hosted Claude Managed Agents sandboxes starting while the registry is unavailable, but only after you opt in. Left at the default, the sandboxes can't start until the registry is back. Opting in means that a tag must never be used twice, since nodes would stay on the older image under that tag. The opt-in is made in `cma-values.yaml` by setting `image.pullPolicy` to `IfNotPresent`.